**Counting unset plugin options and detecting a covered prompt**

Two pieces of information became available in Claude Code 2.1.323. Anyone who installs a plugin with `claude plugin install --json` can learn how many `userConfig` options still lack a setting, by reading `unsetOptionCount` in the result. A mod's pane can find out whether the prompt is covered by a dialog or by a field above it; the prop it is drawn with for this is `isPromptCovered`.